Building a Claude button takes markup plus styles. For the markup, open a link, place the logo inside as inline SVG, and put the words after it:

```html
<a class="claude-button" href="/claude/billing/link">
  <svg xmlns="http://www.w3.org/2000/svg" viewBox="0 0 24 24" width="20" height="20" aria-hidden="true">
    <path fill="#D97757" d="..."/>
  </svg>
  Link your Claude organization
</a>
```

The `...` stands in for the logo's full path data. For the styles, the page must also have the Claude button CSS. This is the pattern for the Linked billing button shown above and equally for the sign-in button, both from the Claude Platform OAuth beta, which might not suit production use.